**Did Legora report any benchmark numbers for Claude on legal work?**

It reported one figure. Anthropic's customer story on Legora, a legal technology company, says Claude Sonnet 4 scored 18% higher on Legora's proprietary large legal evaluation set, measured across big complex tasks. The evaluation set is Legora's own, so the result comes from the company's internal testing. Two areas accounted for the biggest share of the gains: consistency over large tasks and documents, and accurately following complex instructions. The story links this intelligence to Legora's ability to build more sophisticated features.